**Audit logs for a Claude Tag Google Cloud connection**

*Q: Google Cloud logs everything automatically, right? I figured I'd test our Claude Tag Google Cloud identity connection first and look at the audit trail afterward.*

Not the logs you need here. Google keeps Data Access audit logs off by default, so turn them on before you run the test if you want log evidence. Enable them for these services:

- The Security Token Service API, whose entry records the exchange of Claude's identity token.
- Cloud Storage, which the connectivity check calls to read a bucket's metadata.
- The IAM Service Account Credentials API, needed only when the connection acts as a service account.

With those enabled, start a new thread in a Slack channel where the connection applies and ask Claude to run the check.